**`CLAUDE_CODE_RETRY_WATCHDOG_MAX_SUBAGENT_MODEL_LIMIT_WAIT_MS`**

This environment variable was added in Claude Code 2.1.336 and concerns unattended retry mode. It lets that mode end a subagent's wait at a usage limit, where the alternative is sleeping until the limit resets. The Claude Code changelog says it covers some usage limits, so it should not be read as covering all of them. The full name is:

```
CLAUDE_CODE_RETRY_WATCHDOG_MAX_SUBAGENT_MODEL_LIMIT_WAIT_MS
```